**Following an MCP server's tool changes in a loop**

To track a Model Context Protocol (MCP) server's tools under protocol version 2026-07-28, an AI application needs four steps: subscribe, re-fetch the tool list whenever an event arrives, store the result, and tell the LLM when a conversation is running. In the Python pseudo-code below, these map to `client.listen(tools_list_changed=True)`, `client.list_tools()`, `app.update_available_tools` and `notify_llm_of_new_capabilities()`, all gathered in a function called `follow_tool_changes`.

```python
# Pseudo-code for AI application notification handling
async def follow_tool_changes(client):
    async with client.listen(tools_list_changed=True) as sub:
        async for _event in sub:
            tools_response = await client.list_tools()
            app.update_available_tools(client, tools_response.tools)
            if app.conversation.is_active():
                app.conversation.notify_llm_of_new_capabilities()
```

Events may be missed because delivery is best effort, so a client should poll too.